**Q: Trash folders and feedback folders sound disposable. Any reason not to empty the ones Claude Code keeps in `~/.claude/`?**

Check them first, because they hold unsent or recoverable items. Deleting `~/.claude/feedback-bundles/` loses the feedback and bug-report archives you haven't yet sent to your Anthropic account team. Deleting `~/.claude/feedback/drafts/` loses Claude-drafted feedback that you haven't sent.

The trash directories are a recovery path. `~/.claude/skills/.trash/` and `~/.claude/plugins/.trash/` let you recover synced skills and synced plugins that Claude Code removed, and deleting them ends that chance. If you clear the plugin trash, remove only the `.trash/` subdirectory: `~/.claude/plugins/` itself holds your installed plugins and should not be deleted.